**Q: How does the S&P Global tear-sheet skill try to catch a page overflow before the Corp Dev document is built?**

Its Corporate Development (Corp Dev) template has a rule called two-page discipline, which tells Claude to mentally estimate the page count before rendering. The template, part of the S&P Global plugin in the anthropics/financial-services repository, flags one combination in particular: Strategic Fit with 3 long bullets plus Integration Considerations with 4 bullets can consume a full page on their own. If that is the case, the Strategic Fit bullets are compressed first. The profile's target is 2 pages, with no third unless the user explicitly requests a longer format.